`workspace` and `usage_tier` are two spend limit scope types in the Claude API's beta organization endpoints that describe Claude Console organizations. The `workspace` scope selects one workspace by `workspace_id`. The `usage_tier` scope is the monthly spend cap that Anthropic sets from the organization's usage tier, or a higher cap that Anthropic granted. It is read-only, and its `created_at` and `updated_at` equal the organization's creation time, so `amount` can change while `updated_at` does not. Both types appear in the response schema of List Effective Spend Limits, although that endpoint supports Claude Enterprise organizations only.